**Claude Cowork: connecting apps**

Claude Cowork connects to a user's apps through MCP connectors, which the user authenticates. Anthropic's Claude Cowork product guide advises authenticating the connectors used most and names Slack, Gmail, Drive, Asana, and GitHub as examples, noting that there are others. Claude Cowork will also suggest a connector whenever a task implies one.